A Claude API response with HTTP status 200 and a JSON body whose top-level `type` is `"spend_limit"` is what a successful lookup of a spend limit by ID produces. Besides `type`, the example body holds `id`, `amount`, `currency`, `period`, `scope`, `is_enabled`, `auto_raise`, `created_at` and `updated_at`. This body is a `BetaSpendLimit` object, returned by the beta Get Spend Limit endpoint at `GET /v1/organizations/spend_limits/{spend_limit_id}`.